**How does an MCP client announce an extension during initialization?**

*Writing a Model Context Protocol client that can render UI. What goes in the handshake?*

In the design of SEP-2133 (the MCP extensions proposal, created 2025-01-21), you put an `extensions` map in `params.capabilities` of the `initialize` request, next to core capabilities such as `roots`. This example uses protocol version `2025-06-18`:

```json
{
  "jsonrpc": "2.0",
  "id": 1,
  "method": "initialize",
  "params": {
    "protocolVersion": "2025-06-18",
    "capabilities": {
      "roots": {
        "listChanged": true
      },
      "extensions": {
        "io.modelcontextprotocol/ui": {
          "mimeTypes": ["text/html;profile=mcp-app"]
        }
      }
    },
    "clientInfo": {
      "name": "ExampleClient",
      "version": "1.0.0"
    }
  }
}
```

The key is the extension's identifier, and the value is its settings object, here listing a MIME type. SEP-2133 is a historical record, so confirm present requirements in the current MCP specification.